An IT administrator at a logistics firm reviews each add-on before colleagues use it. For this one, she wants to know exactly what kinds of things Claude could make and remove.

The Millentic connector's tool names answer that. Its creation tools include:

```
create_agent
create_automation
create_dashboard
create_form
create_interface
create_model
create_report
create_workspace
```

Its deletion tools include:

```
delete_agent
delete_automation
delete_dashboard
delete_form
delete_interface
delete_model
delete_report
```

Seven resource types appear in both lists: agents, automations, dashboards, forms, interfaces, models and reports. An Interface is Millentic's term for an internal app, and models, along with saved queries, keep business logic in one place. The eighth creation tool shown here, `create_workspace`, covers workspaces. Millentic's Claude marketplace listing adds that every change follows the account's permissions.